**The Models API, Message Batches and `inference_geo`: two platforms only**

The Models API lists models, Message Batches handles batch processing, and `inference_geo` is the parameter for data residency. All three are generally available (GA) on the first-party Claude API and on Claude Platform on AWS, the platform that Anthropic operates. None of them is supported on Amazon Bedrock, Google Cloud Vertex AI or Microsoft Foundry, not even as a beta.